An insurance-quote explainer is being moved from the Google managed version of Claude Models on Google Cloud to the Anthropic managed version. Its requests give Claude Opus 4.5 a fixed token target for reasoning, and the developer has blocked out time to pick a substitute model in case support differs.

No substitute is needed on that account. The token target is extended thinking, set with `thinking.type: "enabled"` and `budget_tokens` on the Messages API, and both Google Cloud versions support it for the same models. Claude Opus 4.5 and Claude Haiku 4.5 are available on each. Claude Opus 4.6 and Claude Sonnet 4.6 are deprecated on each.

The spare time could go toward planning for the feature's own deprecation. Claude 4.7 and later models return a 400 error for a budget. Migrating means removing the budget, setting the type to `"adaptive"` and picking an effort level.